Asking for a final Tesla report before any research, model, valuation or charts exist leads to a failed verification. In a sample exchange, Claude marks all four prerequisites as not found and explains that Task 5, report assembly, requires every previous task to be complete. It sets out the order (company research, financial modeling, valuation analysis, chart generation, then back to Task 5) and asks whether the user wants to begin with Task 1. The exchange is the example verification dialogue in initiating-coverage, an equity research skill in Anthropic's financial-services GitHub repository.